Two minutes after running `claude -p "Reply with one word: connected"`, Priya's terminal still shows nothing: no answer and no error. She is a DevOps contractor testing Claude Code against a client's LLM gateway, the service that forwards model requests to the provider, and she is tempted to fetch coffee and wait.

Silence is the symptom of a wrong or unreachable base URL. Claude Code retries the connection with backoff, and it can sit with no output for several minutes before it reports an error.

Rather than wait, Priya should open the gateway log. If no request is arriving, `ANTHROPIC_BASE_URL`, the variable that sends Claude Code's model requests to the gateway, doesn't point at the gateway. She can compare it with the address that she was given and set it again:

```bash
export ANTHROPIC_BASE_URL=https://llm-gateway.example.com
```